**`allowed_domains` and `blocked_domains` by the numbers**

`allowed_domains` and `blocked_domains`, set on `web_search` or `web_fetch` in Claude Managed Agents (beta header `managed-agents-2026-04-01`), obey these bounds:

* Domains per list: minimum 1, maximum 64.
* Characters per domain: minimum 1, maximum 255.
* Repeats of a domain within a list: none.

Because the minimum is 1, `[]` is refused as ambiguous with a 400 `invalid_request_error`. A tool that needs no restriction from these lists leaves the field out or sets it to `null`.